# Adding navigation to a Word file with the `docx` library

The DOCX Library Tutorial (`docx-js.md`) belongs to the docx skill in the resume-generator demo of the anthropics/claude-agent-sdk-demos repository. It explains how to generate `.docx` files with JavaScript or TypeScript, and it covers three ways to help a reader move around: a table of contents, links to web pages and links within the document.

**Step 1: write plain headings.** A table of contents (TOC) requires headings. The tutorial warns that these must use `HeadingLevel` only, because adding a custom `style` to a heading paragraph breaks the TOC.

```javascript
// Correct
new Paragraph({ heading: HeadingLevel.HEADING_1, children: [new TextRun("Title")] })
// Wrong
new Paragraph({ heading: HeadingLevel.HEADING_1, style: "customHeader", children: [new TextRun("Title")] })
```

The heading text sits in a `TextRun` inside `children`. That follows a general rule in the tutorial: always put `TextRun` objects in a Paragraph's children and never use a text property directly on the Paragraph.

**Step 2: insert the table of contents.**

```javascript
new TableOfContents("Table of Contents", { hyperlink: true, headingStyleRange: "1-3" })
```

**Step 3: link to a web address.** An `ExternalHyperlink` goes inside a Paragraph's children, wraps a run styled `"Hyperlink"` and takes the URL in `link`.

```javascript
new Paragraph({
  children: [new ExternalHyperlink({
    children: [new TextRun({ text: "Google", style: "Hyperlink" })],
    link: "https://www.google.com"
  })]
})
```

**Step 4: link to a spot in the same document.** An `InternalHyperlink` names its target in `anchor`, and the target Paragraph carries a bookmark with the matching value.

```javascript
new Paragraph({
  children: [new InternalHyperlink({
    children: [new TextRun({ text: "Go to Section", style: "Hyperlink" })],
    anchor: "section1"
  })]
}),
new Paragraph({
  children: [new TextRun("Section Content")],
  bookmark: { id: "section1", name: "section1" }
})
```